**`claude-opus-4-8` takes over, then a server error occurs**

Take a Claude API request where `claude-fable-5` refuses and `claude-opus-4-8` begins its attempt. A server error then interrupts that attempt. What reaches the application is the error itself, delivered the way it would be for a request sent straight to a model. Existing server-error handling applies without change. The deciding point is that the attempt had already begun, which is the rule server-side fallback (beta) follows for server errors in a fallback model's run.